**What a server chart upgrade does to the environment key**

`cma-server`, the Helm chart that runs the self-hosted Claude Managed Agents servers on Kubernetes, checks the remaining life of its environment key whenever its `helm upgrade` command runs. If the key expires within 60 days, that run stores a new key in the Secret. This command is the key's only renewal mechanism.

```bash
helm upgrade cma-server kubernetes/server/chart --namespace cma-server -f cma-server-values.yaml --wait
```

The dispatcher reads a newly stored key after you restart it.